**A person opens the approval link too late**

Picture a customer who waits a quarter of an hour before opening the approval page in a Claude Platform OAuth (beta) flow. They land on an error page at `auth.claude.com`, the browser isn't redirected, and your callback route sees nothing. The cause is an expired `request_uri`, the single-use, 10-minute value returned by the pushed authorization request (PAR) endpoint. One that was already used behaves the same way. The fix in both cases is a fresh PAR call that begins the authorization again.